**I'm designing the payload for `POST /v1/user_profiles` on the Claude API. Where do things like country and account status go, and how little can I send?**

Both belong inside `external_user_details`. A user profile, which represents one of your end customers, takes `access_type`, `name`, `metadata`, and `external_user_details`. That last one holds seven fields:

- `entity_type`
- `country`
- `reference_id`
- `onboarded_at`
- `account_status`
- `name_hash`
- `email_hash`

You can send very little, since every field is optional. The one exception concerns an end customer who buys API access from you: that customer's profile needs `access_type` set to `passthrough`.